Filtering `client.models.list()` on capability fields narrows the Claude Models API catalog to the models that meet a requirement. This Anthropic Python SDK pattern keeps models that support adaptive thinking and have a context window of at least 200,000 tokens:

```python
[m for m in client.models.list()
 if m.capabilities and m.capabilities.thinking.types.adaptive.supported
 and (m.max_input_tokens or 0) >= 200_000]
```

The `m.capabilities` test comes first because that field can be `None`, and the page object is iterated directly because it auto-paginates.